**Long chats, so I drop the oldest turns and leave the recent ones untouched, thinking included. Untouched means valid, I'd think?**

Not on Claude models with preserved thinking, such as Claude Opus 5.5 or Claude Mythos 5.1. A thinking block's validity depends on its prefix, which is `system`, `tools`, and every earlier message. Trimming, collapsing, or summarizing older turns changes the prefix of the thinking in the turns you kept, even though those turns are unchanged. The request then fails the prefix check.

There are two ways to avoid that failure. Let the API write the summary, or remove the thinking from the turns you keep. A failed check might or might not return a 400 error, depending on the model.